Step 12 of the Claude for Manufacturing `onboarding` skill checks each unsupported system in a set order. The registry row comes first. Next is a search for a vendor-published MCP, limited to the vendor's domain or the vendor's docs. Last come the registry's access tier and what the `custom-connector` skill would need. Where web search is not available, Claude is told to say so and give the wording "not in our registry — check your vendor's docs".